# Worked example: tuning Claude Opus 5 for two jobs

A team uses Claude Opus 5 through the Claude Messages API for a large refactoring agent and for pull request summaries. Both jobs carry an effort value inherited from an earlier model. Effort is the `output_config.effort` setting, with five levels on this model: `low`, `medium`, `high`, `xhigh` and `max`.

**Step 1: discard the inherited value.** Settings brought over from another model should give way to a fresh effort sweep on the team's evals. The sweep starts at `high`, the default.

**Step 2: the refactoring agent.** Demanding coding and agentic work is the case for `xhigh`; `max` is for tasks that justify unconstrained token spending. At either level, Claude Opus 5 needs a large `max_tokens` to think and act across subagents and tool calls. The team starts at 64k tokens and tunes from there. The same starting figure suits Claude Opus 4.8 at those levels.

**Step 3: the summaries.** Suppose the evals show no quality loss at `low`. The team adopts it, because `low` and `medium` are the primary controls for token cost and response time on Claude Opus 5 wherever quality holds.

**Step 4: summary length.** Lower effort cannot be counted on to shorten the text. On Claude Opus 5, effort governs the volume of thinking, not the length of the visible reply, so the length request goes into the prompt, as in this Python call:

```python
import anthropic

client = anthropic.Anthropic()

response = client.messages.create(
    model="claude-opus-5",
    max_tokens=4096,
    messages=[{"role": "user", "content": "Summarize this change in three sentences: ..."}],
    output_config={"effort": "low"},
)
```